One update can both write and remove key-value labels on a Claude Managed Agents agent. In this body, `foo` is upserted because its value is a string, and `old_key` is deleted because its value is null:

```json
{"metadata": {"foo": "bar", "old_key": null}}
```

An agent stores 16 keys at most, where a key can run to 64 characters and a value to 512. This patch behavior belongs to the `metadata` field of the beta Update Agent endpoint, `POST /v1/agents/{agent_id}`.